**Process environment configuration for Agent SDK telemetry**

Setting variables in the process environment is the recommended way to configure Claude Agent SDK telemetry in production deployments. You define them before the application starts, in a shell profile, Dockerfile, Kubernetes manifest, or orchestrator. The SDK runs the Claude Code CLI as a child process, and by default that child inherits your application's environment. Every `query()` call therefore picks up the OpenTelemetry settings automatically, and `options.env` can be left out entirely.